**Finding files an MCP tool returned by reference**

When an MCP tool points to files through `resource_link` blocks in its result, a TypeScript Agent SDK app on v0.3.257 or later receives them as a list that Claude Code builds, one entry per file. Where to read the list depends on how the call ended. A call that finished in the background puts it under the snake_case name `resource_links` on `SDKTaskNotificationMessage`. Otherwise look for the camelCase `resourceLinks` on `SDKUserMessage.tool_use_result`. Every entry in either list has the type `SDKMcpResourceLink`.